**Seeing identified members in a Smart Report**

By default, a Smart Report (an aggregate analysis of a Claude organization's usage) is rendered without identifying any member. Viewing or downloading the attributed rendering, which ties usage findings to individual, identified members, is logged in the Compliance API's activity feed. So is inspecting one listed session from that rendering, and so is showing an organization admin the members that a recommendation suggests. On `GET /v1/compliance/activities`, all three events carry the type `claude_insights_report_attribution_viewed`.